**`~/.claude/settings.json` for sandbox settings**

`~/.claude/settings.json` is one of the files that can hold settings for Claude Code's Bash sandboxing, the feature in which the operating system limits where Claude's shell commands can write files and which network hosts they can reach. Sandbox settings placed in this file apply across projects. The alternative, `.claude/settings.local.json`, limits a sandbox setting to one project.